**Self-check quiz: five situations at the end of a Claude Managed Agents turn**

Each item describes something a client meets while reading a session's server-sent events (SSE) stream. A `session.status_idle` event includes a `stop_reason.type` that explains the idle.

**1. Your client breaks on idle and calls `sessions.delete()` immediately. It usually works, but sometimes returns a 400: "cannot delete/archive while running." Why?**
The stream emits `session.status_idle` slightly before the queryable status reflects it, so the call can arrive while the session still counts as running. `sessions.archive()` behaves the same way. Poll `sessions.retrieve()` until the status is no longer `running`.

**2. The status is `idle`, but a workflow run is still open. What comes before an archive or delete?**
The runs have to end. Either ask the agent to stop its runs or wait until each one has ended. Otherwise the call might return a 400, and an archive that succeeds ends the run.

**3. The idle carries `retries_exhausted`. Where are the details?**
The failure is terminal, so exit the loop and call `sessions.retrieve()` for the error state.

**4. The idle carries `budget_reached`. Which event holds the final cost?**
The `session.usage` event that arrived immediately before that idle.

**5. A session on a self-hosted sandbox idles with `requires_action`, and no tool confirmation or custom tool result is pending. Where do you look, and how does the work restart?**
The worker failed its claimed work item, typically on a memory-store mount error that is logged only on the worker host. Read the logs there, fix the host, and send `user.interrupt` to re-queue the work.